# Worked example: two people, one browser profile, Claude for Outlook

Priya and Marco use Claude for Outlook, part of Claude for M365, through the same browser profile, so they share one local storage. Read each case independently.

## Case 1: Marco resets his writing data

The storage holds writing data under each person's key. Marco opens settings and, under "Writing style", selects "Delete what Claude has learned about my writing". Priya's data under her own key stays. The Writing style and Instructions fields are common to both people, so she sees them change too. Data stored while the add-in had no per-user key is deleted, because it may be Marco's. A read of his sent mail that was running is stopped or prevented from saving. His open chat, which holds scratchpad text, gives way to a new one. A chat in a second pane remains open but can no longer save the scratchpad if it had read it.

## Case 2: Marco signs out

He signs out in Outlook, or in another Office app that shares Outlook's storage, and confirms. Deletion is immediate and covers every user's Claude for Outlook data in that storage, so Priya's Outlook conversations go along with his.

## Case 3: Marco's account follows Priya's

Priya's Claude account left Outlook conversations behind, on an add-in version that has this deletion behavior, and Marco opens Claude for Outlook with his own Claude account. Selecting "Delete and continue" deletes Priya's data, and the shared Writing style and Instructions fields may change for Marco as a result. Selecting "Use another account" signs out and leaves everything in place.